Undoing a change raises three questions: at what point should it be reversed, how is the reversal carried out, and how does the team know the reversal succeeded? The answers are labeled Trigger, Steps and Verification, and together they form the Rollback Plan, the step-by-step reversal plan included in the change request template of the `/change-request` skill in Anthropic's Operations plugin.